**Briefing: the Resolume Arena MCP Server plugin**

The Resolume Arena MCP Server is listed as a plugin in the Claude marketplace on claude.com, at `claude.com/marketplace/plugins/resolume-arena-mcp-server`. Its listing carries the one-line summary "Control Resolume Arena using natural language" and offers an "Add to Claude" link.

**Whose server it is.** The listing describes it as the official Resolume MCP server.

**What it does.** The server lets AI assistants control Resolume Arena in real time. Natural language is the means of control, so a person states in ordinary words what should happen in Arena, and the assistant acts on Arena through the server.

**What it works on.** Its stated purpose is building and managing compositions in Arena. The listing names three kinds of operation:

- loading sources
- applying effects or removing them
- adding and removing layers, columns and groups

Two of these run in both directions. An effect can be put on or taken off, and a layer, column or group can be added or removed. For sources, loading is the operation that the listing names.

**Version condition.** The listing states the requirement as "Requires Resolume Arena 7.26+". Version 7.26 is therefore the minimum, and later versions also qualify. An installation of Arena older than 7.26 falls short of the requirement.